**Our SIEM team wants Claude security events "in OCSF." What is that, and where does the conversion for Security posture activities happen?**

OCSF stands for Open Cybersecurity Schema Framework, an open schema for security events, published at https://schema.ocsf.io/. Anthropic defines a mapping from Security posture activities in the Compliance API to OCSF classes and attributes, and you apply that mapping in your own pipeline. The conversion belongs between two steps: first read the activities from the Compliance API, then translate them to OCSF, and only after that store them. If the destination is your security information and event management (SIEM) system, the translation code therefore runs before the storage step.